**Telling failed Plugin version uploads apart**

An HTTP status alone may not say why a Plugin version upload failed, since three of the endpoint's specific codes share status 400. The field that distinguishes them is `error.details.error_code` in the response body of Create Plugin Version, `POST /v1/organizations/plugins/{plugin_id}/versions`. A client should also be ready for the general HTTP errors, which every method can return. This endpoint belongs to the Plugins API, which serves only Claude Enterprise organizations and excludes Claude Platform (Claude Console) organizations as well as those with HIPAA readiness enabled.